Rosa coordinates volunteers for a community food bank and lives in spreadsheets. She has been copying survey comments out of her sheet, pasting them into a chat with Claude, and carrying the replies back by hand. She would like to try working from a spreadsheet without designing anything from a blank page.

Claude for Sheets is the product to look at, and it came with a shortcut. According to a reference answer in the Claude Cookbook's retrieval augmented generation (RAG) guide, published July 2, 2024, users could get started quickly by making a copy of a provided Claude for Sheets template workbook.

Rosa's first step is therefore to duplicate the template workbook and work in her own copy. That advice reflects the guidance as it stood in July 2024.